The head of customer experience at a subscription company worries that an automated agent will bend her carefully written rules and leave customers unhappy. She looks for a company that has reported on this. Anthropic's case study of Decagon, a customer support platform whose AI agents run on Claude, gives two relevant results.

First, the case study reported that Decagon saw higher customer satisfaction, and it gave the cause as Claude's ability to follow complex instructions and policies exactly. Second, Decagon decreased its own customer support volume, which freed time and resources for growing its business. The first result speaks to her concern about rules being followed, and the second concerns the support load inside Decagon itself.